**What is a session with Impel's dealer roleplay agent actually like? Do reps type to it or talk?**

They talk. The dealer roleplay agent that automotive AI company Impel built with Claude works through speech-to-text and text-to-speech, according to Anthropic's case study. It runs custom tracks that cover roles from sales through support, and it opens in character as a dealer. One opening goes: "I've got about 30 minutes before I need to jump into a floor meeting, so let's make this count. I'm Derek".

Each session is scored on four things: objection handling, rapport, product knowledge and next steps. The agent then sends the scorecard as a direct message in Slack.